**Hiring freeze just hit. Can I kill the links in Claude Enterprise invitation emails that already went out?**

Yes, for invites that are still `pending`. Withdrawing one deactivates the link in its invitation email. In the Python SDK:

```python
client = anthropic.Anthropic()

deleted_invite = client.organization.invites.delete("invite_01QrStUvWxYzAbCdEfGhIj")
print(f"id: {deleted_invite.id}")
```

This sends `DELETE /v1/organizations/invites/{invite_id}` and needs the `write:members` scope. The other two states are rejected: an `expired` invite returns 400, and an `accepted` invite returns 400. Anyone who accepted before the freeze is already a member, so remove the member instead of withdrawing the invite. Listing with `statuses[]=pending` first gives you the IDs that can be withdrawn.